Two former classmates are each about to set up Anthropic's Product Counsel plugin (`product-legal` in the anthropics/claude-for-legal repository). One is an associate at a large law firm and the other is a staff lawyer at a retailer. They want to know what information to gather first, and whether they will face the same questions.

They will not, because the `cold-start-interview` skill branches on practice setting. For a midsize or large firm, it tells Claude to ask about the approval chain, billing thresholds, and who signs off above the user, so the associate should have those ready. For an in-house user, it tells Claude to ask about the escalation matrix (the routing for matters needing more senior sign-off), who the GC/CLO (general counsel or chief legal officer) is, and when something goes to the business.